When a `PreToolUse` hook rejects a tool call in a TypeScript Agent SDK run, no `"permission_denied"` event appears in the stream. The same is true when the hook returns an allow or ask decision and a deny rule overrides it. Changing how the run handles permission prompts makes no difference, because this gap exists under all configurations. The event that stays silent for these hook-path denials is `SDKPermissionDeniedMessage`.